Preferences that should follow you into each project you open with Claude Code, such as a model choice, terminal adjustments or a pre-approved file read, are personal settings. You write down only the keys you want to change, since anything left out stays at its default. Save them in the `.claude` folder of your home directory, at the path `~/.claude/settings.json`.